**I run paid social for a small shop and I'm looking at the Meta Ads Skills - Automations.app plugin for Claude. Is it only about writing ad creative, or does it go wider than that?**

It goes considerably wider. Creative is one topic among eight that the plugin's twelve AI agent skills cover, and there it takes the form of creative QA, meaning quality checks. According to the Claude marketplace listing for this plugin from Automations.app, the full range is Business Portfolio, Facebook and Instagram placements, creative QA, Meta Pixel and Conversions API, catalog ads, lead quality, attribution, and experiments. So measurement and testing topics such as attribution and experiments sit alongside the placement and creative work.